`platform_memory_created` is a Claude Compliance API activity, returned by `GET /v1/compliance/activities` as a `PlatformMemoryCreated` object, that records the creation of an agent memory document. `memory_id` is the tagged memory ID, such as "mem_01HX...". `memory_store_id` is the tagged ID of the memory store the memory belongs to, such as "memstore_01HX...". The optional, nullable `memory_version_id`, such as "memver_01HX...", identifies the memory version produced by the change and links the event to the version history.